An instructional coach is reviewing a tiered science lesson and expects to find three separate goals, one each for struggling, on-level and advanced students. He finds only one and asks whether something is missing.

Nothing is missing. In the science teacher plan that Anthropic's `k12-lesson-differentiation` skill describes, the Learning Objective is a single statement covering all tiers. Its wording depends on the curriculum. When use of OpenSciEd is confirmed, either because the teacher says so or because the uploaded lesson carries OpenSciEd structural markers, the objective follows this pattern:

"Students will figure out [DCI element] by using [SEP] to make sense of [phenomenon]."

DCI means disciplinary core idea, and SEP means science and engineering practice. The phenomenon is the one that anchors the lesson.